For a seminar on technology access, a lecturer wants a founder's own account of what makes bringing AI development to non-programmers hard. Christel Buchanan, Founder and CEO of the no-code platform ChatAndBuild, gave one in Anthropic's customer case study. "We faced three seemingly impossible challenges," she said. The first was enabling "a grandmother in rural Thailand to build sophisticated AI applications using her native language with the same power as a Stanford CS graduate." The second was creating AI agents that do not just respond but "actually learn, remember, and grow more valuable over time." The third was scaling "to support millions of cognitive assets while maintaining safety and performance." The case study describes each such agent as human expertise converted into a digital asset.